Some identity providers pass a sign-in along to a second host. When such a provider is neither Microsoft Entra ID nor AD FS but accepts the Windows sign-in, an administrator setting up Claude Desktop's no-click **Auto-connect** (version 20.10192.0 or later) for a managed MCP server has two tasks. The provider's own address goes in the Local intranet zone, and the second host goes in the OAuth field named **Additional redirect referrer hosts**.